**Trying a risky refactor without disturbing current work**

Lucía has half-finished edits in her checkout of a mobile app and wants Claude to attempt a sweeping rename. Her habit has been to clone the repository into a second folder for each experiment.

Claude Code's `--worktree` flag covers this. It starts the session in a new git worktree, a separate working copy of the repository, so Claude's changes stay isolated from her main checkout:

```bash
claude --worktree
```

One default matters as a project grows: the new worktree checks out the entire repository. If Lucía's repository is large, she can set `worktree.sparsePaths` in `.claude/settings.json`. That setting uses git sparse-checkout to write only the listed directories, plus root-level files, to disk, which makes worktrees start faster and take less space.